**Hold on to the first message behind a launch design**

The opening message that asked Claude for a launch design is worth keeping, because you can send it again for a later launch. Reusing it is the way to repeat the design process for anyone who can't save that process as written, reusable steps for Claude. Those saved steps are known as skills, and the kept first message stands in for them when skills are off for your use of Claude.